# How to reject unsafe paths in a Python memory handler and tell Claude why

With Claude's memory tool, your application executes the file commands that the model requests. The steps below add a path guard in Python and report refusals correctly.

**1. Route every path through one function.** All commands need the check, and `rename` needs it twice, for `old_path` and `new_path`.

```python
from pathlib import Path

STORE = Path("agent_memory").resolve()
TRAVERSAL = ("../", "..\\", "%2e%2e%2f")

def locate(path: str) -> Path:
    if path != "/memories" and not path.startswith("/memories/"):
        raise ValueError(f"Error: {path} is not under /memories")
    if any(seq in path.lower() for seq in TRAVERSAL):
        raise ValueError(f"Error: {path} contains a traversal sequence")
    target = (STORE / path[len("/memories"):].lstrip("/")).resolve()
    try:
        target.relative_to(STORE)
    except ValueError:
        raise ValueError(f"Error: {path} leaves the memory directory")
    return target
```

**2. Keep all three layers.** The first test demands the `/memories` prefix. The second refuses traversal sequences, including the URL-encoded `%2e%2e%2f`, and stops input such as `/memories/../../secrets.env`, which would otherwise reach outside the directory. The third uses Python's built-in utilities: `pathlib.Path.resolve()` produces the canonical location, and `relative_to()` confirms containment. Here it catches `/memories/..`, which matches none of the listed sequences. In other languages, use the equivalent built-in path security utilities.

**3. Return the failure as a tool result.** Put the message in `content`, reuse the request's ID and set `is_error` to true.

```python
def error_result(tool_use_id: str, message: str) -> dict:
    return {
        "type": "tool_result",
        "tool_use_id": tool_use_id,
        "content": message,
        "is_error": True,
    }
```

The rejection messages above are this example's own wording. The same block shape carries the standard errors, such as `"Error: The path /memories/notes.txt does not exist"`, and the approach resembles error handling for the text editor tool.